Three SQL statements, run as a database administrator (with `psql`, for example), prepare PostgreSQL for self-hosted Claude Managed Agents:

```sql
CREATE ROLE cma_server LOGIN PASSWORD '...';
GRANT cma_server TO CURRENT_USER;
CREATE DATABASE cma_server OWNER cma_server;
```

In place of `...` goes a password generated by `openssl rand -hex 32`. Until the Kubernetes Secrets are created, that password is kept as `PG_PASSWORD`, next to the Claude API key as `UPSTREAM_KEY`, in a `chmod 600` file named `secrets.env` that is removed afterward.